**`ccr_agent_proxy_profile_updated`**

`ccr_agent_proxy_profile_updated` appears in the Activity Feed when a Claude Tag Bundle's instructions, repositories or plugins change; "proxy profile" is the feed's term for a Bundle. Its `profile_id` field holds the Bundle's `id`. The other Claude Tag `ccr_agent_proxy_` events (profile, credential and rule events) hold `profile_id` too, with the exception of some events for replaced secrets.